Before a product team connects Claude to the open web, their security reviewer asks a simple question: what protections does the vendor say it includes? She wants the answer in the vendor's own words for her review notes.

For Tavily, a connector that gives Claude real-time web access, the Claude marketplace listing says users can "ship with security built in with PII redaction and prompt injection protection." Two features are named there. PII redaction is the removal or masking of personally identifiable information. Prompt injection protection guards against text written to hijack a model's instructions, a risk that arises when an agent reads outside content. The reviewer records both as claims made in Tavily's listing, which presents them as built into the product.